**One command for installing the MCP Apps skill on different agents**

Developers who want an install method that is not tied to a single AI coding agent can run one `npx` command to obtain the skill that scaffolds MCP Apps, the interactive UI applications of the Model Context Protocol (MCP):

```bash
npx skills add modelcontextprotocol/ext-apps
```

The skill it provides, `create-mcp-app`, is a folder of instructions and resources for the agent. The tool behind this cross-agent command is the Vercel Skills CLI.